**Undoing a Zoom user creation when the meeting step fails**

Creating a Zoom user and then a meeting takes two REST API calls, so the first can succeed while the second fails. A rollback removes the new user in that case. In the partner-built Zoom plugin (anthropics/knowledge-work-plugins), the "User and Meeting Creation Chain" guide triggers the rollback on two conditions: `createUserAutoActivate` already returned a user, and the error message contains "meeting". The original error still reaches the caller. The function that implements this pattern is `provisionUserWithMeetingSafe`.

```javascript
createdUser = await createUserAutoActivate(userInfo, accessToken);
const meeting = await createMeetingForUser(createdUser.id, meetingInfo, accessToken);
```

```javascript
if (createdUser && error.message.includes('meeting')) {
  console.log(`Rolling back: deleting user ${createdUser.id}`);
  try {
    await deleteUser(createdUser.id, accessToken);
  } catch (deleteError) {
    console.error('Rollback failed:', deleteError.message);
  }
}

throw error;
```